Priya runs an agent that reviews warranty requests against a long policy handbook kept in its system prompt. Caching is already on, yet the bill is too high, and her manager suggests a smaller model.

She should first test an explicit prompt caching breakpoint, a `cache_control` marker on the system block in the Claude API. In the Claude Cookbook guide "Cost Optimization on the Claude API" (August 9, 2026), adding one to an auto-cached claims agent on Sonnet at medium effort cut cost per task from about $0.050 to about $0.022. Both trials still passed 10/10. Among the levers added to that interactive loop, it alone moved the cost-quality frontier (the best pass rate at or below a given cost) at the quality bar. In Python:

```python
system = [
    {
        "type": "text",
        "text": SYSTEM_PROMPT,
        "cache_control": {"type": "ephemeral"},
    }
]
```